**An assistant made for advisory work**

The owner of a small wealth practice has tried general-purpose chat tools and wants something built for people who advise clients on money. She also wants to know whether other firms use it and which AI it runs on.

Zocks is one product that fits her search. It is an AI assistant for financial advisors, and it appears on the Claude Marketplace under the label "AI Platform for Financial Services," marked as powered by Claude. Zocks describes its purpose as automating operational work and growing the business with AI built for financial services.

On adoption, Zocks says it is trusted by 5,000+ firms. That figure is the company's own claim and counts firms, not individual advisors. The owner can read the Zocks listing at claude.com/marketplace/agents-products/zocks, and Zocks can be bought through the Claude Marketplace.